A computer science student, Luca, asked Claude Code to restructure his parser, and four messages later the approach has clearly failed. He starts reversing the edits file by file and wonders how to get the discussion back to where it stood before the wrong turn.

Claude Code has a command for going back: `/rewind`. It returns the conversation, the code, or both to a previous point, a feature called checkpointing. Luca can restore both and try a different design, or rewind just one of the two. The command has a further use, which is to summarize from a message he selects.

```
/rewind
```

Two aliases reach the same command, `/checkpoint` and `/undo`. Whichever name he uses must come at the start of his message, because Claude Code recognizes commands only there.